**Does the draft review apply beyond fundraising documents?**

*I like the three-question check for grant drafts in Claude for Nonprofits. What comes after I run it, and is it only meant for fundraising? I also have a board update to finish.*

The three questions ask whether each claim is sourced, whether each gap is marked with a bracketed placeholder, and whether any fact appears that you didn't provide (if one does, ask Claude for its source). Once you've answered them for a draft made in Claude Cowork, pick one of three paths: use the draft, revise it, or start over. The check isn't limited to fundraising. Your board update can be reviewed the same way, as can a job posting or any other draft.